In the Claude API, the `tool_choice` parameter has types named `any` and `tool`, and both of them force tool use. Claude Fable 5.2 (`claude-fable-5-2`) accepts neither. A request to this model that sets `tool_choice` to type `any` returns a 400 error, and type `tool` gets the same 400 response. Code being pointed at Claude Fable 5.2 should be checked for both values.